**I've been treating the return value of `vo.embed(...)` as the vector itself and my loop makes no sense. What does the Voyage AI Python client hand back?**

You get a result object, and the vectors sit one level down in its `embeddings` attribute. That attribute is a list holding one vector for each text you passed in.

```python
import voyageai

vo = voyageai.Client()
texts = ["Sample text 1", "Sample text 2"]
result = vo.embed(texts, model="voyage-4", input_type="document")

first = result.embeddings[0]   # vector for "Sample text 1"
second = result.embeddings[1]  # vector for "Sample text 2"
```

Two inputs produce a list of two vectors. With `voyage-4` called this way, `first` and `second` each contain 1024 floating-point numbers, which is that model's default embedding dimension. Loop over `result.embeddings` rather than `result`.